Three times this week, a logistics coordinator named Dev has been told by his background assistant that the same shipment is delayed. Each alert came from a different wake-up, and none of them knew about the others.

The fix in Anthropic's guide "Building always-on agents" is the memory type called past messages. An always-on agent works across many separate runs, each a brief period of work, so it should keep track of what it has already told the user to avoid repeating itself.

There are two ways to do it. The agent can store the record in a separate file that is loaded at the start of each run. Alternatively, the worker, the background service that starts runs, can load the agent's last few messages with the user. Either way, the agent sees that Dev already knows about the delay.